The Zoom plugin's cobrowse-sdk troubleshooting guide advises keeping the server's role in a Zoom CoBrowse SDK integration narrow. It names three responsibilities: token minting (issuing the tokens), optional auditing and routing. It also warns against inventing "session creation" semantics on the server, since the SDK already owns them. The advice appears as part of the fix for confusion over whether the customer or the agent creates the session.